**Sessions keep state until someone deletes it**

Finishing work with an agent does not remove the record of that work. In Claude Managed Agents (beta), sessions are stateful resources whose transcripts remain until they are deleted by you, and this holds for sessions that use Model Context Protocol servers through the MCP connector. Managed Agents is classed as not eligible for zero data retention (ZDR). Self-hosted Managed Agents under Legacy ZDR is the only stated exception.